Copy.ai, a go-to-market AI platform, chose Anthropic because of what Claude could do beyond simple text generation, according to Anthropic's case study. The stated reason was Claude's ability to deliver complex cognitive tasks well suited to marketing and content creation, fields where creativity and brand consistency matter. At the time of the case study, Copy.ai was using the Claude 3 models Opus, Sonnet and Haiku.